# Code review: tunnel cleanup with anthropic-sdk-go

This review covers a change that retires a tunnel and one of its certificates through the beta `client.Beta.Tunnels` service of the Anthropic Go SDK. Error handling is trimmed for space.

```go
certs, err := client.Beta.Tunnels.Certificates.List(ctx, tunnelID, listParams)
cert, err := client.Beta.Tunnels.Certificates.Get(ctx, tunnelID, getParams)
_, err = client.Beta.Tunnels.Certificates.Archive(ctx, tunnelID, archiveParams)
_, err = client.Beta.Tunnels.Delete(ctx, tunnelID)
```

**Line 1 is correct.** `Certificates.List` takes `tunnelID` and `anthropic.BetaTunnelCertificateListParams`, calls GET /v1/tunnels/{tunnel_id}/certificates, and returns `*pagination.PageCursor[anthropic.BetaTunnelCertificate]`. Its sibling `Certificates.New`, which POSTs `anthropic.BetaTunnelCertificateNewParams` to that path and returns `*anthropic.BetaTunnelCertificate`, takes `tunnelID` too.

**Lines 2 and 3 pass the wrong ID.** For `Certificates.Get` and `Certificates.Archive`, the positional string is the certificate ID. Since both IDs are Go strings, the compiler accepts the mix-up. `Get` uses `anthropic.BetaTunnelCertificateGetParams` and maps to GET /v1/tunnels/{tunnel_id}/certificates/{certificate_id}. `Archive` uses `anthropic.BetaTunnelCertificateArchiveParams` and maps to POST /v1/tunnels/{tunnel_id}/certificates/{certificate_id}/archive. Either one returns `*anthropic.BetaTunnelCertificate`.

**Line 4 calls a method that does not exist.** The Tunnels service has no `Delete`, and it has no `Update` either. What it provides is `Archive`, which takes the tunnel ID and `anthropic.BetaTunnelArchiveParams`, sends POST /v1/tunnels/{tunnel_id}/archive, and returns `*anthropic.BetaTunnel`.

The requested revision:

```go
certs, err := client.Beta.Tunnels.Certificates.List(ctx, tunnelID, listParams)
cert, err := client.Beta.Tunnels.Certificates.Get(ctx, certificateID, getParams)
_, err = client.Beta.Tunnels.Certificates.Archive(ctx, certificateID, archiveParams)
_, err = client.Beta.Tunnels.Archive(ctx, tunnelID, tunnelArchiveParams)
```